Dr. Nwosu's lab staff move among several Claude products during a week, and the admin who supports them wants each new conversation to begin from a known model in all of them. He also worries that people will linger on older models after a release.

In Claude Enterprise, the switch named "Always start with the default model and effort level" makes new conversations start on the defaults. It works in chat, Claude Cowork, Claude Code, Claude for Microsoft 365, Claude Design, and Claude Science. The org-wide switch is in Organization settings > Models, and roles that set their own default model have the same switch in the role editor, which covers the lab's custom role.

The second worry needs no manual cleanup. Sticky defaults upgrade automatically: when a launch changes the default model, the sticky model moves to the new default, so no one is left on an older model.